A linked Claude Console organization may see its own events recorded yet find nothing about its members signing in or its members' groups changing. Those activities belong to the Claude Enterprise parent organization, so having Enterprise Frontier Safeguards in the linked organization does not capture them while the parent has the API switched off. The setting that matters is the parent organization's Compliance API, and enabling it starts activity recording across all linked organizations.